**Q: How do I know whether the Operations Command Center dashboard was really refreshed after Claude for Manufacturing's morning pulse runs?**

Check the wording of the reply. The morning-plant-pulse skill tells Claude to say "updated" only when the publish returned a URL in that run. If it cannot publish, the instruction is to save the page to `pulse-output/` and say "the dashboard was not updated." The reply itself is a summary of about 150 words that names the page. The full page appears in the reply only if nothing could be written.